**Q: Curious about an edge case. A teammate updates a memory in the Claude Console, and in the same window my agent removes that file in its self-hosted sandbox. Does the removal wipe out my teammate's update?**

The update survives. With Claude Managed Agents (beta), a memory that changed in the store and was deleted in the sandbox since the previous sync is a conflict. For a store attached with `access: "read_write"`, the worker that syncs your sandbox handles it at the next sync by writing the store's version back to disk. The file reappears and the agent's deletion is lost.

The tool call that deleted the file still succeeded, and the agent gets no notice. Only a warning in the worker's log shows what happened.